**Q: Fastest Azure regions for a Claude CMEK vault?**

`eastus2` and `northcentralus`. An Azure Key Vault in either region gives the lowest latency when it holds a customer-managed encryption key (CMEK) for Claude Platform or Claude Enterprise.

Region is a latency recommendation, separate from the settings that the vault must have. Wherever it sits, the vault needs RBAC authorization on, purge protection on (which can't be reversed), and public network access enabled. If you plan to use the 256-bit AES key that Anthropic strongly recommends for new keys, the vault must also be Premium tier.